**Which options does the Claude desktop class take? I want to share one settings object between my browser and computer toolsets.**

Only part of it can be shared. `BetaAbstractComputerToolset20260801`, the beta class for the computer use tool in the Claude Python and TypeScript SDKs, takes `configs`, `confirm`, and `tool_configs` (`toolConfigs` in TypeScript). You pass those three the same way as for the browser class.

The URL policy, the file policy, and the state report are browser-only, and the computer class has none of them. Leave them out of what you hand to the desktop driver. Defaults differ too: on the computer class, every tool you implement is on unless `configs` turns it off.